Which data handling statuses apply when a prompt is measured through `/v1/messages/count_tokens`, the token counting endpoint of Claude Platform? There are two, and both read "Eligible". The first, zero data retention, comes with a note that Covered Models are subject to restrictions. The second is HIPAA readiness, for which token counting is listed as eligible with no further details attached.